Two services at a bike-sharing company both let the API reroute declined questions to another Claude model. During a config audit, an engineer notices they opt in with different strings, one ending in `2026-06-01` and one in `2026-07-01`, and wonders whether one is a typo or whether the line can be deleted.

Neither is a typo, and the line must stay. Server-side fallback, which retries a refused Messages API request on another model, is in beta and requires a beta header. Either `server-side-fallback-2026-07-01` or `server-side-fallback-2026-06-01` meets that requirement. Beta headers give access to features before they join the standard API.

The header accompanies each request, including later turns of a conversation. The Python SDK sends it through `betas`:

```python
client = anthropic.Anthropic()

response = client.beta.messages.create(
    model="claude-opus-5-6",
    max_tokens=1024,
    fallbacks="default",
    messages=[{"role": "user", "content": "My bike won't unlock. What now?"}],
    betas=["server-side-fallback-2026-07-01"],
)
```